**Q: Our MCP screenshot tool sends back images. No request fails on our Foundry deployment, yet the pictures don't seem to come through. What's going on?**

Check which hosting option the deployment uses. In Microsoft Foundry, Claude deployments hosted on Azure replace images from MCP tools with text, and they return no error when doing so. A successful response therefore tells you nothing about whether the image was kept.

This differs from the other Azure-hosting limits. Using code execution or the Files API on such a deployment fails visibly with `400 Bad Request`, whereas the image substitution is silent. The replacement is specific to the Hosted on Azure option, so a workflow that relies on MCP tool images should run on a deployment hosted on Anthropic.